Hana manages quality for a shipping company's support bot. She worries that an automated grader will wave through a reply that lists two of three delivery zones because it is mostly right, leaving customers in the third zone misinformed.

The Claude judge in the Claude Cookbook guide "Retrieval augmented generation" (July 2, 2024) handled such a case strictly. The judge compares a Generated Answer with a reference Correct Answer. In the recorded run, where Claude 3.5 Sonnet was the judge, one question concerned regional availability. The generated reply correctly named Canada and Europe but omitted the United States. The judge called that a significant omission and returned:

```xml
<is_correct>false</is_correct>
```

One missing critical item was enough to fail an otherwise accurate answer. To apply the method, Hana lists every required zone in her reference answer, since that text is what the judge compares against.